**Q: My work Mac has endpoint protection and NVIDIA OpenShell's host binaries won't run on it. Can I still try Anthropic's openshell-policy example?**

Yes. The openshell-policy reference implementation, at `managed-agents/self-hosted-sandboxes/openshell-policy` in Anthropic's claude-quickstarts repository, has an appendix on running the OpenShell gateway in Docker. It is written for machines where OpenShell's host binaries cannot run, and it gives macOS with endpoint protection as its example. The project holds Claude Managed Agents sessions in OpenShell sandboxes to a signed ceiling on network access, and it otherwise has you run the `../openshell` demo first. The Docker route replaces that step. On the machine you need Docker, `jq`, Python and the `ant` CLI, and you install nothing of OpenShell's.